`POST /v1/organizations/users/{user_id}/sign_out` is a beta Admin API endpoint for Claude Enterprise organizations. It ends every sign-in session on the member's Claude account, across all browsers and devices. The request also ends each trusted device, meaning a browser, computer, or phone that the person registered as trusted for sensitive actions. Afterward, the person has to register each of those devices again. With the Python SDK, which sends the beta header for you, the call looks like this:

```python
client = anthropic.Anthropic()

user = client.beta.organization.users.sign_out("user_01AbCdEfGhIjKlMnOpQrSt")
```